The Token and Scope Troubleshooting guide in the Zoom plugin, a partner-built Claude plugin in Anthropic's knowledge-work-plugins repository, warns that "some endpoints are not usable with some token types". Its fix pattern is to validate that the Zoom endpoint being called actually supports the app's type. The app types the guide distinguishes are Server-to-Server OAuth, General App (User OAuth), Chatbot, Meeting SDK and Video SDK.